**Q: I'm new to our rotation and keep seeing Claude's incident charts. Is there a convention behind the captions and titles, or does it improvise?**

There is a fixed convention, set by the charts reference in Anthropic's claude-tag-oncall plugin. Each chart gets a one-line caption whose first part is the takeaway, followed by the time window and where the data came from. Every number in a caption must also appear in the message text, so that text and charts never disagree. Titles use plain words that name the finding, never the metric id, and they include the date. The axis shows absolute times. One timezone is used throughout, and it is named.